**Which Ruby class reaches the Google managed Claude offering?**

*I'm new to this. Our team uses Claude Models on Google Cloud, the Google managed one, and we write Ruby. What client class do I want, and is there anything else to install?*

Use `Anthropic::VertexClient`. That is the Anthropic Ruby SDK's client for Claude Models on Google Cloud (Google managed), and it requires the `googleauth` gem, so your `Gemfile` needs both gems:

```bash
bundle add anthropic
bundle add googleauth
```

Watch the label in parentheses, because there are two Google Cloud offerings with similar names. Claude Models on Google Cloud (Anthropic managed) uses a different class, `Anthropic::GoogleCloudClient`, which is in beta and also needs `googleauth`. For the Google managed offering, `Anthropic::VertexClient` is the match.